Explicit permission from the user, granted through macOS security prompts, is required before Claude can reach Microsoft PowerPoint through its marketplace extension for that application. The mechanism that does the controlling is AppleScript automation on macOS. Both the permission requirement and the AppleScript mechanism belong to PowerPoint (By Anthropic), the extension that lets Claude create presentations, manage slides and edit content.